**Once Claude Code starts a task, do I have to wait until it finishes?**

*I assumed it plans everything once, runs it, and I just sit there. Yesterday it headed the wrong way and I watched it go.*

You can step in whenever you like. Claude Code works through what is called the agentic loop, a cycle Claude follows for every task: it gathers context, takes action, verifies the results, and repeats until the task is done.

The work isn't a fixed plan executed blindly. Every tool use returns information, and that information shapes the next step. You can interrupt the loop at any point to redirect Claude, so there is no need to wait for the end when you see it going off course.